`startAudio()` and `startVideo()` are the last two calls in the Zoom plugin's iOS Session Join Pattern, a Swift example for the Zoom Video SDK in the Claude plugin for Zoom integrations. They follow the `videoSDK.joinSession` call, with audio started through `audioHelper` first and video through `videoHelper` second.

```swift
try videoSDK.audioHelper.startAudio()
try videoSDK.videoHelper.startVideo()
```

Although the code places them directly after `joinSession`, the example's notes add this advice: "Trigger media start after successful join callback when possible."